**`timeout_minutes` in Claude Code Action**

`timeout_minutes` was a Claude Code Action v0.x input, set under the step's `with:` block, and it is deprecated in v1.0. Its replacement is not another input of the action. Workflows use GitHub Actions' own `timeout-minutes` key, spelled with a hyphen, and configure it at the job level.

```yaml
jobs:
  claude-task:
    runs-on: ubuntu-latest
    timeout-minutes: 30 # Moved to job level
    steps:
      - uses: anthropics/claude-code-action@v1
        with:
          anthropic_api_key: ${{ secrets.ANTHROPIC_API_KEY }}
```